The booking API of a yoga studio chain has always issued one kind of token, good for every internal service. Now a partner's AI agents need the class schedule, and the developer wonders whether that all-purpose token will do.

It should be narrower. The agents run on Claude Managed Agents and sign in with a workload authorization grant, a short-lived JWT from Anthropic that identifies an agent and its organization (in beta, available by request). The grant arrives at the studio's OAuth token endpoint together with a `resource` parameter, whose value comes from the MCP server's protected resource metadata.

Once every verification check on the grant has passed, the authorization server returns a bearer access token and restricts its audience to that `resource` value. For a request that carries `resource=https%3A%2F%2Fmcp.example.com%2Fmcp`, the token's audience is `https://mcp.example.com/mcp`.